When a member of a Claude Team or Enterprise organization looks for Google Drive in their connector list and doesn't find it, the cause can be that no Owner has added the connector for the organization yet. The Owner's step makes it appear, and every member still signs in with a Google account of their own. The plan itself is not the obstacle, since Free, Pro, Max, Ultra, Team, and Enterprise all include the Google Drive connector.